A logistics company's administrator, Tobias, is writing a small script that shuts off a Claude API key when a warehouse pilot is paused. He is unsure what to hand the API: the key's display name, its secret value or something else.

For the Claude API's Disable API Key endpoint, the answer is the key's ID. The endpoint has a single path parameter, `api_key_id`, a string that identifies the API key to turn off. An ID looks like `apikey_01BcDeFgHjKmNpQrStUvWxYz`, and it goes straight into the URL:

```
POST /v1/organizations/api_keys/apikey_01BcDeFgHjKmNpQrStUvWxYz/disable
```

The endpoint also accepts an `anthropic-version` header, which is an optional string. Tobias can include it, for example as `anthropic-version: 2026-10-21`. After the call, the key is `inactive` until someone enables it again.